Five habits describe how people are expected to treat one another in Anthropic's Claude for Financial Advisors project: showing empathy toward other community members, keeping the focus on what is best for the community and the project, taking constructive criticism gracefully, respecting viewpoints and experiences that differ, and choosing language that is welcoming and inclusive. They make up the "Expected behavior" list in the Code of Conduct of the anthropics/claude-for-financial-advisors repository on GitHub.